Request counts at a camping-gear rental company's proxy run higher than its itinerary agent's activity would suggest, and the log shows a `400` followed by a near-identical call. The agent runs on a self-hosted Claude Managed Agents server with the `anthropic` provider, and `ANTHROPIC_BASE_URL` names the proxy.

The pattern traces to `inference.model_fallback` (`CMA_INFERENCE__MODEL_FALLBACK`), which applies to `anthropic` only and is `true` by default. With it on, model calls ask for server-side fallback by carrying a `fallbacks` field and this header:

```
anthropic-beta: server-side-fallback-2026-07-01
```

A proxy might reject the field or the header. If its answer is a `400` or a `422`, the server sends the same call a second time without either of them, which explains the pairs in the log. The developer can make the proxy accept both, or set `inference.model_fallback` to `false` so that calls no longer ask for fallback.